**Q: Which should my Claude Sonnet 5.5 handler look at first: whether the JSON is valid, or why the response ended?**

Check why it ended. A `stop_reason` of `"max_tokens"` means the response hit its token limit, and you should count it as failed. The rule covers both ways of getting JSON from Claude Sonnet 5.5: structured outputs, and parsing JSON that you requested in the prompt.

```python
def is_failed(stop_reason: str) -> bool:
    return stop_reason == "max_tokens"
```

Validity doesn't override this. With structured outputs, a response that stopped at `"max_tokens"` should be retried even when its text holds valid JSON. Run the Python check above before any parsing or field validation.